**Which `otlp_endpoint` applies when three are set**

Suppose a direct provider deployment of Office agents on Microsoft Office (Amazon Bedrock, Google Vertex AI, or a gateway) has one `otlp_endpoint` in the manifest URL, another in a user's `extn.otlp_endpoint` Entra claim, and a third in the bootstrap endpoint's JSON response. The add-in sends traces to the custom OpenTelemetry collector named in the bootstrap response. Without that third value, the Entra claim would override the manifest. This order of manifest, then Entra claims, then bootstrap response is the channel precedence rule.